**Q: No access to `inline-tools-2026-09-15`. Tool definition changed, conversations still open. Freeze or rename?**

Freeze, in most cases. On Claude models with preserved thinking, thinking blocks are bound to the `tools` sent before them, so the recommended approach is to keep each tool's text fixed for the life of the conversation and replay it. The definition goes stale, but the reasoning stays valid. Renaming is the strictly append-only route under `mid-conversation-tool-changes-2026-07-01`, and it takes three moves:

1. Declare the revised tool under a new name with `defer_loading: true`.
2. Announce the new name with `tool_addition`.
3. Withdraw the old name with `tool_removal`.

The new name is needed because `tool_addition` is by reference and cannot redefine an existing tool.